While moving a car-rental FAQ bot from PHP to Java, a developer copies the Claude API exception names across, and only the bad-credential handler fails to compile. The two SDKs differ on one status class: 401 is `AuthenticationException` in PHP and `UnauthorizedException` in Java.

The remaining per-status names are shared: `BadRequestException` (400), `PermissionDeniedException` (403), `NotFoundException` (404), `ConflictException` (409), `ContentTooLargeException` (413), `UnprocessableEntityException` (422), `RateLimitException` (429), `GatewayTimeoutException` (504), and `OverloadedException` (529). Their location changes, though. Java keeps them in the `com.anthropic.errors` package, and PHP keeps them in the `Anthropic\Core\Exceptions` namespace. In both languages a class also catches its subclasses, so list narrower classes first.